Resumable Messages, when turned on, changes what a Claude API refusal looks like. A refusal is the response returned when a safety classifier declines a request. With the feature on, the block that was interrupted is left out of `content`, and the response can return a token for resuming on another model. That token replaces the fallback credit token, the one otherwise redeemed in a custom retry to avoid paying for a second cache write.